**Q: My host relays messages between two sessions, and the recipient runs without asking for permissions. How do I get a message delivered when the sender runs the same way?**

Declare the sender's permission class in `fromMode`. Version 0.3.234 of the Claude Agent SDK for TypeScript allowed a peer `origin` injected by the host to carry this field, which states the permission class of the sending session. With it declared, a same-class message is delivered to a recipient that runs without asking.

Two conditions apply. The field belongs on a peer `origin` that your host injects, and the delivery covers messages whose sender is in the same class as the recipient. Declaring `fromMode` is optional.